Three warehouses supply an online yarn shop, and its stock assistant needs a count from each. The lookups don't depend on one another, yet the developer's current design runs them in sequence.

Programmatic tool calling on Claude Platform lets Claude's code run them in parallel. Any tool that allows a code execution caller is exposed to that code as an async Python function, awaited with top-level `await`. Several calls can therefore go through `asyncio.gather`. The Python that a supported model such as `claude-sonnet-5-5` writes could look like this:

```python
import asyncio

results = await asyncio.gather(
    get_stock({"warehouse": "north"}),
    get_stock({"warehouse": "south"}),
    get_stock({"warehouse": "harbor"}),
)
```

Each call passes one dict of arguments and returns a string, the text of the `tool_result` that the shop's backend sends. The developer enables this by including the code execution tool (`code_execution_20260120` or later) and setting `"allowed_callers": ["code_execution_20260120"]` on `get_stock`.